**So Claude executes my `create_calendar_event` function on Anthropic's side and hands me back a `tool_result`, right?**

That has the direction reversed. For a tool you define in the `tools` array of a Claude API request, Claude only asks for the call. Its response includes a `tool_use` content block holding the tool name, a unique `id` and the structured `input`. Running the function is your code's job, and so is writing the `tool_result` block, which you send to Claude in a user message. In Python, where `block` is the `tool_use` block and `run_tool` is your own dispatcher:

```python
result = run_tool(block.name, block.input)
tool_result = {
    "type": "tool_result",
    "tool_use_id": block.id,
    "content": json.dumps(result),
}
```

In short, `tool_use` flows from Claude to you, and `tool_result` flows from you to Claude.